To keep idle sessions' `/workspace` files from being deleted while rolling back self-hosted Claude Managed Agents on Kubernetes, an operator sets one value to `0`. The edit goes in every sandbox values file that already sets it, for the old release as well as the new one. Before overwriting anything, record what the new release's files currently hold. The setting, which governs idle cleanup, is `dispatcher.retentionDays`.